For a newsroom's archive-search tool, a developer is saving a collection of requests in his API client so that teammates can manage the link to their internal MCP server. He wants to set shared headers once and needs the precise values.

The Tunnels API at `/v1/tunnels`, which manages MCP tunnels on Claude Platform (research preview), requires three headers on every request:

```
Authorization: Bearer <token>
anthropic-version: 2026-10-21
anthropic-beta: mcp-tunnels-2026-06-22
```

Here `<token>` is the access token exchanged through Workload Identity Federation (WIF), with the `workspace:manage_tunnels` scope. An Admin API key is not accepted in its place. The older beta value `mcp-tunnels-2026-05-19` belongs to the deprecated `/v1/organizations/tunnels` surface, so it stays out of this collection. These headers and this token are for Claude Platform, and a Claude Enterprise tunnel uses its own tunnel credentials.